**`ExitWorktree` in Claude Code 2.1.327**

`ExitWorktree` is the Claude Code tool that can remove a git worktree. In version 2.1.327 (November 17, 2026) it was changed to ask before removing a worktree that may hold unsaved work. In don't-ask mode, or in a session with nobody to answer the question, the removal was refused. The exceptions were an allow rule, auto mode or bypass permissions mode, any of which could allow the removal.